Does the helper that Claude Desktop installs on a remote machine open a network port? It doesn't listen on one, but Claude Code and the programs Claude Code launches may do so. Desktop communicates with the helper by way of the user's SSH connection and a Unix socket. On a Linux or macOS machine, a socket mode of 600 and a folder mode of 700 keep other users from connecting, with root as the exception. The socket, located under `~/.claude/remote/run/`, is named `rpc.sock`.